**When does the SDK first try to renew a federated token?**

*I'm new to this. Do I have to renew the Claude API token myself, and will a brief failure of the token endpoint break my requests?*

The Anthropic SDK handles renewal. With Workload Identity Federation, it exchanges your identity provider's JWT for a short-lived Anthropic token, caches that token, and makes its first renewal attempt 120 seconds before expiry. This attempt is the advisory refresh, and it consists of a new token exchange.

An unreachable token endpoint at that moment doesn't stop your requests. The SDK goes on serving the cached token, which stays good for roughly another 90 seconds. That tolerance ends at the mandatory refresh, 30 seconds before expiry, where a failed exchange produces an error.